Python packages reach Claude's sandbox from pypi.org, files.pythonhosted.org and pythonhosted.org, and npm packages from registry.npmjs.org, npmjs.com and npmjs.org. Yarn is covered by yarnpkg.com and registry.yarnpkg.com, Rust by crates.io, index.crates.io and static.crates.io, and Ubuntu by archive.ubuntu.com and security.ubuntu.com. Claude can also contact github.com and two Anthropic hosts, api.anthropic.com and statsig.anthropic.com. Together these make up the approved network domains for Claude's code execution and file creation feature, and they are reachable only while network access is enabled.